Claude Cowork gives Claude access to a user's local files and lets it complete tasks autonomously. In a Claude Enterprise customer Q&A, Anthropic asked Justin Spratt of Quantium, an Australian AI and data analytics company, where Cowork fits and what is holding back broader enterprise rollout. Spratt answered that, given Cowork's increased capability, Quantium was carefully weighing how to balance it with the company's trust obligations. He named identity management as one of the major components under consideration.